A security team that already operates its own tools can have Claude conversation content and activity events flow into them, on Claude Enterprise as well as on Claude Platform. That is Anthropic's description of how Claude fits an existing security stack, and the company walks through it in the on-demand webinar titled "Securing & Governing Claude: The Compliance API and Security Integrations".